**Briefing for Admins: What Claude Ship Costs and When Charges Start**

Claude Ship, Anthropic's beta product for automating pull requests on GitHub, has usage-based pricing. It consists of three agents: Code Review finds bugs, PR Steward works on fixes, and Claude Approvals applies an approval policy.

**Spend controls.** Admins can set spend limits for Code Review and for PR Steward. To size the cost, Anthropic suggests setting caps first and then piloting on a few repos.

**Claude Approvals.** This agent carries no base charge, yet a policy can produce costs in two ways. Classifiers that a team defines in the policy are billed on the tokens they use. A policy that uses Claude's review triggers a billed Code Review, and it does so even in observe mode, the mode in which Claude Approvals posts decisions without approving anything.

**Defaults.** An admin has to turn PR Steward on before it does any work. Claude Approvals does nothing on a repo that lacks a policy file.

**Independence of the agents.** A team takes up each agent separately, repo by repo. The single exception is the policy that uses Claude's review: it brings Code Review to that repo and controls when Code Review runs there.

**Recommended order.** Anthropic advises starting on one repo with one agent. Code Review comes first: connect the GitHub repo, set a monthly spend limit, check the average cost per review, and add repos after that. PR Steward follows in Manual mode, where a developer's comment starts it, and it becomes on by default once the team trusts it.